**Where is the prompting advice for Claude Sonnet 5.6?**

*I'm new to Claude and starting a coding agent on Claude Sonnet 5.6. I'd like to avoid edits I didn't ask for. Is there anything specific to this model, or only general advice?*

Claude Sonnet 5.6 has its own Anthropic guide, "Prompting Claude Sonnet 5.6", and unrequested changes are one of its topics. The guide also covers effort, reducing thinking, research and long agent tasks, computer use, progress updates and reports, system prompt rules, formatting instructions, and safeguard refusals. Read it before the general techniques in "Prompting best practices". Claude Sonnet 5.5 and Claude Sonnet 5 each have a separate guide, and a technique that names either model needs testing on your own evaluations before you use it on Sonnet 5.6.